A bookkeeper at a small crypto fund has just been handed the company's TRES Finance account and faces a long list of exports without knowing which one answers her manager's question. The official TRES Finance plugin for Claude Code, which covers blockchain accounting workflows, ledger management and transaction analysis, includes a skill for this problem. The skill, `tres-report-advisor`, recommends the right TRES report.

Among the skill's reference files is the TRES Finance Report Catalog, at `skills/tres-report-advisor/references/report-catalog.md`. The catalog describes itself as a complete reference for all 18 TRES Finance reports. Each entry gives the report's API type, its Excel tabs, its key columns, its primary use cases and cross-references to related reports, so the bookkeeper can compare reports by what they contain and what they are for.